**Added prompt complexity has a performance cost**

Extra complexity can degrade how well a Claude model performs, and defensive measures around a prompt are one source of such complexity. A developer therefore weighs that possible loss of performance against how much risk there is of the prompt's contents getting out. According to the reference answers in Anthropic's Claude Cookbook guide on retrieval augmented generation, dated July 2, 2024, this is the balance to strike when guarding against prompt leaks.